A security incident and a planned retirement share one need on Claude Platform: the MCP tunnel's token must become invalid and its domain must be detached. Both results come from archiving the tunnel. In either procedure the Claude Console offers this through its **MCP tunnels** list, and during breach response an API call is an accepted alternative to the Console. MCP tunnels on Claude Platform are a research preview, and Claude Enterprise customers use their own procedures for these tasks.